A patched file inside `node_modules/` changed how a Claude-powered contract-clause tagger's eval behaved, yet the runner started without complaint. The developer had believed that approving the harness locked everything down.

In the Claude API skill's `runner-scaffold.mjs`, running with `--approve-harness` records a sha over a limited set of files: the runner, any lockfile beside it or in the directory it is run from, and `_state.json.harness_paths`. The harness-integrity gate built on that sha is a change detector for those files alone. It does not cover `node_modules/`, and a helper file that is not listed in `harness_paths` goes unnoticed too.

The limit matters most when the hillclimb loop, the skill's repeated improvement rounds, allowlists the runner command so rounds can proceed unattended. At that point the allowlist entry is the security boundary, not the sha.